**Routing requests and handling jobs in the vidIQ plugin**

Sending a request to the right workflow is one of several duties that the vidIQ plugin for Claude assigns to a single component. The same component takes care of media jobs and authorized account changes, and it uses vidIQ MCP to research both creator opportunities and channel performance. In the plugin's marketplace listing, this component appears as `vidiq-mcp-specialist`.